Summarization evaluation, as the Claude Cookbook guide "Summarization with Claude" (August 7, 2024) describes it, is a notoriously challenging task. Many other natural language processing tasks have clear-cut, objective metrics, but judging a summary often does not. The process can be highly subjective, because different readers value different aspects of a summary. What counts as the "best" summary also shifts with the specific use case, the target audience and the desired level of detail.